While wiring up a travel-booking site, a developer writes raw HTTP calls to follow the flight-search subagent. Every attempt to open its stream returns 404.

On a Claude Managed Agents (beta) stream URL, a 404 has a short list of causes: a wrong path, a wrong ID, or a request with no managed-agents beta header at all. The header case is easy to misread. Thread endpoints are beta-gated, so without the header they don't exist, and the response says not found.

Check the path first. These are the two stream endpoints:

```
GET /v1/sessions/{session_id}/events/stream
GET /v1/sessions/{session_id}/threads/{thread_id}/stream
```

There is no `/threads/{thread_id}/events/stream`, because `/events/stream` exists only at the session level. Next, compare the IDs against `GET /v1/sessions/{session_id}/threads`. Finally, confirm that the request sends the `managed-agents-2026-04-01` beta header.